After starting a Claude Managed Agents session under the `managed-agents-2026-04-01` beta, a developer needs two values to find its trace: the session ID, such as `sesn_abc123`, and the workspace of the API key. Keys in the Default workspace use the word `default`, while keys elsewhere use their workspace ID in that position. For a Default workspace key, the trace address is `https://platform.claude.com/workspaces/default/agents/sessions/sesn_abc123`.